**`IZoomSDKRenderer` and `IZoomSDKRendererDelegate`**

`IZoomSDKRenderer` and `IZoomSDKRendererDelegate` are the Zoom Meeting SDK interfaces used for both video capture and share capture, as described in the Zoom plugin's Windows guide in anthropics/knowledge-work-plugins. The renderer subscribes to a user's stream, and the delegate, which the app implements, receives frames. Video capture uses `RAW_DATA_TYPE_VIDEO` and comes from a webcam; share capture uses `RAW_DATA_TYPE_SHARE` and comes from a screen, window or app.

```cpp
err = createRenderer(&g_shareRenderer, g_shareDelegate);
err = g_shareRenderer->subscribe(userId, RAW_DATA_TYPE_SHARE);
```